**What goes in the standard GPL header? Is there a template?**

Yes. The appendix of the GNU General Public License v3.0 (GPLv3), reproduced in THIRD_PARTY_NOTICES.md of the anthropics/skills repository for FFmpeg 7.0.2, supplies one. It opens with two lines to fill in:

```
<one line to give the program's name and a brief idea of what it does.>
Copyright (C) <year>  <name of author>
```

Next comes a statement that the program is free software which you can redistribute and/or modify under the GNU General Public License, "either version 3 of the License, or (at your option) any later version". A no-warranty paragraph follows, saying the program is distributed "WITHOUT ANY WARRANTY". The template ends by pointing anyone who did not receive a copy of the license to https://www.gnu.org/licenses/.